A company that wants Claude to search its documents, read them, extract data from them, approve them, send them for signing and archive them can find a plugin for this in the Claude marketplace. Claude carries out those actions inside the user's own account, under the permissions that user holds. The plugin is PaperOffice, which is aimed at companies and calls itself "the headless DMS for Claude" (a DMS is a document management system). Its page is claude.com/marketplace/plugins/paperoffice.